**Content that can cause Claude to hold a Slack result**

Secret keys, credentials, personal identifiers and security incidents can each cause Claude to pause a result and show it to the requester first. So can people matters (compensation, HR and performance records; layoffs, offboarding, hiring and candidates; protected-class, medical and health information) and business matters (customer, deal and other commercial information; privileged legal material; company strategy, unannounced plans and in-flight projects). These are examples of what Claude Tag's sensitive-content check screens for, without guaranteeing detection, before a result from a member's own claude.ai connectors, called personal connectors, posts directly to a Slack channel.